**`anthropic.BetaSessionNewParams`: four settings in one struct (Go SDK, beta)**

`BetaSessionNewParams` carries the configuration that `client.Beta.Sessions.New` uses to create a Claude Managed Agents session. `Agent` references an agent that already exists, `EnvironmentID` picks the environment, `AsyncTools` enables async tools through its `OfEnabled` variant, and `Resources` lists mounted files. All four can be filled in for a single call.

```go
session, err := client.Beta.Sessions.New(ctx, anthropic.BetaSessionNewParams{
    Agent: anthropic.BetaSessionNewParamsAgentUnion{
        OfString: anthropic.String(agent.ID),
    },
    EnvironmentID: environment.ID,
    AsyncTools: anthropic.BetaManagedAgentsSessionAsyncToolsParamsUnion{
        OfEnabled: &anthropic.BetaManagedAgentsSessionAsyncToolsEnabledParams{},
    },
    Resources: []anthropic.BetaSessionNewParamsResourceUnion{{
        OfFile: &anthropic.BetaManagedAgentsFileResourceParams{
            FileID:    file.ID,
            MountPath: anthropic.String("/data.csv"),
        },
    }},
})
if err != nil {
    panic(err)
}
```